The export button in a translation agency's glossary tool produces a file of paths with no text beside them. The glossaries were written by a Claude Managed Agents translator into a memory store, the public-beta collection of text documents that survives between sessions, and the export code simply loops over the list call.

That is the default at work. `client.beta.memory_stores.memories.list` uses `view="basic"` unless told otherwise, and the basic view returns metadata only. Passing `view="full"` includes `content` in each listed item. In Python:

```python
for m in client.beta.memory_stores.memories.list(store.id, path_prefix="/", view="full"):
    if m.type == "memory":
        print(m.path, m.content)
```

The type check skips `memory_prefix` entries, which are directory-like nodes with only a `path`. An index page that needs no text can stay on `"basic"`. The SDK sets the `agent-memory-2026-07-22` beta header itself.